A product requirements document (PRD) reads like a team's own work when its sections come in the team's usual order and at the usual depth. To get that from Claude Cowork and avoid a generic spec, the user puts the organization's PRD template in the folder Cowork works from and refers to it by file name in the prompt. With a template called prd-template.docx, the wording is "draft it in prd-template.docx".